# A conversation about requesting a key for the Safety Cases API

An engineer and an organization admin on Claude Platform discussed a new integration with the Safety Cases API, which is in beta and belongs to the Compliance API. The Compliance API was already on for their organization.

**Engineer:** I'm building a tool that finds new Safety Cases from Anthropic, reads their flagged messages, and sends our response. We get 7 calendar days to notice a case, investigate, and respond, so I'd like our tooling to spot them. Which scopes should I request?

**Admin:** There are none to select. I create a Console Admin API key, and two scopes come with it automatically. `read:compliance_review_cases` lists and reads Safety Cases and Safety Notices. `write:compliance_review_cases` responds to a Safety Case.

**Engineer:** Does the read scope give me the flagged prompts?

**Admin:** No. Safety Cases and Safety Notices never hold a message's prompt or response. Your tool gets an access token to read a flagged message.

**Engineer:** Can I have one key per developer?

**Admin:** I'd rather not. While the API is available to us, every Console Admin API key that we create gets this access, so we limit who creates and holds them, and we delete the ones we don't need. The key also keeps all the usual Console Admin API key abilities, such as managing workspaces.

**Engineer:** We sit under a parent organization. Will I see the cases of the other organizations under it?

**Admin:** You won't. The key reaches our organization's Safety Cases and no others.